Moving a plugin script off the SDK and onto a plain HTTP client shifts one duty to the developer: stating the API version. The SDK and the `ant` CLI attach the version header automatically, but a raw request to the Claude Enterprise Plugins API has to include it, next to the Enterprise Admin API key. The key goes in `x-api-key`, and the version is sent as `anthropic-version: 2026-10-21`. If the request also sends JSON in its body, it adds `content-type: application/json`.